**Questions and answers: how Anthropic's Marketing and Finance teams customize Claude**

*Why do these examples appear in Anthropic's Enterprise AI Transformation Guide?*
They belong to Chapter 05, "Building an AI-first enterprise: real-world examples from Anthropic." That chapter holds that isolated use cases are not where the most dramatic gains come from; those gains come from redesigning whole workflows around what AI can do.

*What did Marketing build?*
The team wrote custom instructions that encode Anthropic's voice and style guidelines. Their purpose is to keep Claude-generated content aligned with brand standards.

*What content is drafted this way, and how fast?*
Content creators draft blog posts, social media campaigns and product announcements with Claude's assistance. Anthropic says the work finishes in hours where it previously required days of iteration.

*How does Claude figure in campaign planning?*
Anthropic's marketing teams use it to generate multiple creative variations quickly. They test different messaging approaches and identify what resonates with target audiences before committing resources to production.

*What did Finance build?*
Finance created custom prompts with three jobs: extracting key metrics from quarterly results, flagging anomalies that require investigation, and drafting narrative explanations of variance analysis.

*What else does Finance use Claude for?*
Financial analysts automate routine reporting with it, generating executive summaries from complex datasets that, according to Anthropic, previously took days of manual compilation. Finance also uses Claude to translate technical financial concepts into clear business language, which Anthropic says makes it a more effective partner to business units.